`POST /v1/agents` is the call that has to come before `POST /v1/sessions` in Claude Managed Agents (beta `managed-agents-2026-04-01`). A session needs an agent that already exists. Creating the agent returns an `id` such as `agent_abc123`, and the session request then refers to that ID in its `agent` field.

```bash
HEADERS=(
  -H "Content-Type: application/json"
  -H "x-api-key: $ANTHROPIC_API_KEY"
  -H "anthropic-version: 2026-10-21"
  -H "anthropic-beta: managed-agents-2026-04-01"
)

# 1. Create the agent
curl -X POST https://api.anthropic.com/v1/agents "${HEADERS[@]}" \
  -d '{"name": "Coding Assistant", "model": "claude-opus-5-6", "tools": [{"type": "agent_toolset_20260401", "default_config": {"permission_policy": {"type": "auto"}}, "configs": [{"name": "web_fetch", "enabled": false}, {"name": "web_search", "enabled": false}]}]}'

# 2. Start the session
curl -X POST https://api.anthropic.com/v1/sessions "${HEADERS[@]}" \
  -d '{"agent": "agent_abc123", "environment_id": "env_abc123"}'
```